Anthropic's campaign-plan skill, found in the marketing plugin of the anthropics/knowledge-work-plugins repository, gives a piece of advice on dividing a marketing budget once its size is set. Spending within that budget should be allocated across two kinds of marketing: brand, which the skill labels long-term, and performance, which it labels short-term. The advice is listed under the skill's percentage-of-revenue budgeting method.